**Q: We want Claude Code Action v1.0 to pick up issues when they're labeled or assigned, with progress comments and our own prompt. Which labels and assignees count, and how do I change that?**

On `labeled` and `assigned` issue events with `track_progress` (the input that enables tracking comments) and a `prompt`, two matching rules apply. The label must match the `label_trigger` input, whose default is `claude`. The assignee must match `assignee_trigger` if you set one.

To use another label, set `label_trigger` to that label. To filter labels yourself in the workflow's `if:` condition, set it to an empty string, which accepts any label when a `prompt` is set:

```yaml
label_trigger: ""
```